Before sending a lengthy transcript to Claude, a program might want two answers from the Claude API: which models are available, and how many tokens the message holds. The list of available Claude models, with their details, comes from `GET /v1/models`, the Models API. The token count, useful for managing costs and rate limits, can be had ahead of sending with this request:

```http
POST /v1/messages/count_tokens
```

It is the endpoint of the Token Counting API.